The "revoke nothing" rule appears at two checkpoints while a Claude Enterprise MCP tunnel install switches to a certificate authority (CA) that setup added. The first is `openssl verify`, run with OpenSSL 3 on the stored server certificate against the stored CA: any result other than `OK` means you stop and revoke nothing. The second is the CA fingerprint: if the install's fingerprint doesn't match the CA that setup added, revoke nothing and replace the CA that setup created. On a research preview tunnel, these steps apply from release 3.0.0 onward.